Network transfer charges on a customer's bucket can be influenced by the fact that Anthropic performs its reads and writes from Anthropic's own regions. The cloud provider bills any such transfer along with key operations, writes, reads, and storage. Those provider charges are what a Claude Platform customer budgets for with the Enterprise Frontier Safeguards beta, since Anthropic itself doesn't charge for the feature.